`@anthropic-ai/bedrock-sdk` is the TypeScript package whose default export, `AnthropicBedrock`, calls Claude on Amazon Bedrock (`bedrock-runtime`). The constructor takes `awsRegion`, and the `global.` prefix on the base model ID selects the global endpoint, which routes dynamically.

```typescript
import AnthropicBedrock from "@anthropic-ai/bedrock-sdk";

const client = new AnthropicBedrock({
  awsRegion: "us-west-2"
});

const message = await client.messages.create({
  model: "global.anthropic.claude-opus-4-6-v1",
  max_tokens: 256,
  messages: [{ role: "user", content: "Hello, world" }]
});
```

The latest SDK sends API version `2026-10-21` by default, which models numbered 4.6 or lower don't support on Bedrock and can reject with a 400 error. For this model, install with `npm install @anthropic-ai/bedrock-sdk@0` and pin the version.